Brex, a financial platform covering corporate cards, spend management, banking and travel, began exploring various AI models in 2023. It went on to choose Claude. Anthropic's case study on Brex gives two reasons for the choice: Claude's technical capabilities, and Anthropic's approach to model development and security. Brex uses Claude in Amazon Bedrock.